**A missing reason is not proof of an Inference hooks check**

Checked content and unchecked content can look alike in Claude's Compliance API activity feed. An upload or in-place update of a Claude project document carries no "not checked" reason if the Inference hooks endpoint checked it. The same gap appears on older records that predate the field, in shadow mode, for uploads to which no check applies, and for content outside the Inference hooks rollout percentage. For this reason, a `claude_project_document_uploaded` or `claude_project_document_updated` record that lacks `inference_hooks_not_checked_reason` cannot be counted as checked.